**What has to be on my laptop before I start the Claude apps gateway walkthrough for AWS?**

Two tools: the AWS CLI v2 and Docker. The CLI has to be authenticated as well as installed, because the walkthrough provisions the deployment with `aws` commands. Docker needs to be installed locally. You also need an AWS account with permission to create the resources the example uses: the ECS on Fargate service or EKS Deployment, the ECR repository, the RDS for PostgreSQL instance, the Secrets Manager secrets, the IAM role, and the internal Application Load Balancer. The remaining prerequisites for Claude apps gateway on AWS are infrastructure: a suitable VPC, an OIDC web application, and a TLS hostname with a certificate.